**What happens after the screening is paid for**

Once an underfunded Claude API latency study has covered its single-request, log and count measurements and its quick screening of model configurations, four items compete for the rest. Surviving configurations get their first full pass over the eval, and their later passes follow. Individual changes are then measured alone, ordered by how much each is expected to save. Only if funds remain are several changes switched on at once. Those multi-change sets, called combinations, are the lowest priority, and a search may end before reaching them.